# Decision guide: `awsAuthRefresh` or `awsCredentialExport` for Claude Code on Amazon Bedrock

Teams that sign in with AWS SSO or a corporate identity provider can have Claude Code refresh credentials automatically. Two settings do this, both added to the Claude Code settings file, and their trigger conditions differ. What your command produces usually settles the choice.

**Does the command update the `.aws` directory?** Choose `awsAuthRefresh`, which runs only when credentials are expired. For an SSO profile named `myprofile`, the whole configuration is:

```json
{
  "awsAuthRefresh": "aws sso login --profile myprofile",
  "env": {
    "AWS_PROFILE": "myprofile"
  }
}
```

**Does the command print credentials?** Choose `awsCredentialExport`, which runs at session start and on each credential reload. The command must output JSON, in one of two layouts. The nested layout is:

```json
{
  "Credentials": {
    "AccessKeyId": "value",
    "SecretAccessKey": "value",
    "SessionToken": "value",
    "Expiration": "2026-01-01T00:00:00Z"
  }
}
```

The flat layout is what `aws configure export-credentials --format process` emits. It has the same keys at the top level, without the `Credentials` wrapper.

**If you export, should you include `Expiration`?** The field can be omitted, and the choice sets how long Claude Code keeps the credentials:

| Output | Cache lifetime |
| :- | :- |
| Valid ISO 8601 `Expiration` | until five minutes before that time |
| No `Expiration` | one hour |

**Are your default credentials valid but for the wrong account?** That points to `awsCredentialExport`. It runs even when the AWS default credential provider chain has valid credentials, whereas `awsAuthRefresh` is skipped while the credentials still work.